**For a flagged call made through AWS, I see both `subject` and `signed_principal`. Which should I rely on?**

Both belong to a `federated_actor` in review items from the Claude API's beta Compliance API (`GET /v1/compliance/review/items/{item_id}`). That actor is the cloud identity that sent the message through Claude Platform on AWS or Claude Models on Google Cloud (Anthropic managed). Its `provider` is `aws` (`account_id`, `signed_principal`) or `gcp` (`project_number`).

On AWS, `subject` is the ARN of the caller's session, or of its IAM principal when no session exists. A role session's ARN ends in the session name, which the caller may have picked. `provider.signed_principal` is the IAM principal's ARN, and AWS signed it, so prefer it when you want the signed value.